The "auxi" skill in the Auxi plugin for Claude sets a broad scope for itself. Its description says to use the skill for any PowerPoint request, "even a small one", and names what such a request may involve: a presentation, a deck, slides or a .pptx file. Aligning is among the tasks it mentions. Most of the plugin's tools require the auxi add-in to be running in PowerPoint.